**The `updated_at` field of a `BetaAcademyEnrollment`**

`updated_at` is an RFC 3339 timestamp on the `BetaAcademyEnrollment` object returned by List Academy Enrollments, a beta Claude API endpoint. Its value is the latest of three events:

1. When Claude Academy recorded the enrollment.
2. The last change to `status` or `badge_issued_at`.
3. When the member moved the enrollment to this organization.

The endpoint is available to Claude Enterprise organizations only, and not to Claude Platform (Claude Console) organizations or organizations with HIPAA readiness enabled.

```json
"updated_at": "2026-12-08T18:04:10Z"
```